An antiques appraisal app combines its own auction-records lookup with `web_search`. Its dispatcher tries to run every tool name it finds in a Claude API response, and it crashes because it has no function called `web_search`.

Two block types are being confused. A `tool_use` block asks the application to run a client tool, such as the auction lookup. A `server_tool_use` block concerns a tool that Anthropic executes, showing what ran and what came back. The dispatcher should act only on `tool_use` blocks.

Usually the server execution is complete when the response arrives. There are two main exceptions. One is a paused loop, marked `pause_turn`. The other is a turn that also calls a client tool: if Claude calls both in the same group of parallel calls, the `server_tool_use` block has no result yet, and the API runs it after the client results are returned.